**The `plugin-fired indicator` badge**

`plugin-fired indicator` is a badge in the HTML report that Claude Code's `claude plugin eval` command produces. It marks a grader, one of the pass/fail checks attached to a test case, that doesn't count toward the score. A grader such as `tool_used: Skill` carries it. Seeing the badge tells you that the grader's result is displayed in the report without being part of the score.